An administrator disables a workspace's encryption key at 14:00, sends a test request at 14:20, and gets a normal response. On Claude Platform that result is consistent with a key that really is disabled, because successful responses can continue for up to one hour before requests to the workspace begin to fail. This delay applies when a customer-managed key (CMEK), the key an organization holds in its own key management service, is revoked or disabled after it has taken effect on that workspace.